**Why MCP event subscriptions start at revision `2026-07-28`**

Revisions of the Model Context Protocol (MCP) before `2026-07-28` have no per-request client capabilities, no `server/discover` and no `subscriptions/listen`. Subscribing to upstream events, as SEP-3415 (created 2026-10-05) designs it, relies on all three, so the feature is defined only from `2026-07-28` onward. It is the Events extension, named `io.modelcontextprotocol/events`. A client may declare that name in its per-request capabilities to show that it understands the extension:

```jsonc
{
  // Other request fields...
  "params": {
    "_meta": {
      "io.modelcontextprotocol/clientCapabilities": {
        "extensions": {
          "io.modelcontextprotocol/events": {},
        },
      },
    },
  },
}
```